Dispatchers at a freight brokerage don't want to click "approve" thirty times an hour, yet they won't let their agent act unchecked. The developer has a list of twelve actions and must pick which ones pause for a human.

Reversibility is a useful criterion when designing an agent on the Claude API. Actions that are hard to reverse, such as external API calls, sending messages and deleting data, can be gated behind user confirmation. On this list, that points to booking through a carrier's API, texting a driver and deleting a shipment record.

Each of those becomes a dedicated tool with typed arguments, so the harness, the code that handles Claude's tool calls, can hold the call until a dispatcher confirms. Easily undone work, like drafting a route note, is a weaker candidate for a gate.